**Python one-liner to remove a whole Claude Enterprise group, and what should I watch for?**

With Anthropic's Python SDK:

```python
client = anthropic.Anthropic()

deleted_group = client.beta.organization.rbac_groups.delete(
    "rbac_group_01UvWxYzAbCdEfGhIjKlMn"
)
```

The SDK sends `DELETE /v1/organizations/rbac_groups/{rbac_group_id}`, which requires an Enterprise Admin API key carrying `write:rbac_groups`. A successful call answers with:

```json
{
  "id": "rbac_group_01UvWxYzAbCdEfGhIjKlMn",
  "type": "rbac_group_deleted"
}
```

Watch for two things. First, former members keep their organization membership but lose the permissions of the group's attached roles, and any group spend limit stops applying to them. Second, a `scim` group, meaning one provisioned by your identity provider, is not deleted: the API returns 400 because the identity provider owns it.